Tomás, a new hire at an architecture studio, clicked on Claude in Slack out of curiosity and received an introduction with a few channel names in it. He has never signed up for Claude and asks the office manager whether someone created an account in his name.

The message doesn't imply an account. Once the Claude app for Claude Tag is installed, any member of the Slack workspace who opens a direct message with Claude receives its welcome message, whether or not they have linked a Claude account. The welcome message is the introduction Claude posts when a member first opens a direct message with it. It suggests public channels to add Claude to, and if Tomás selects **Add to channel** on one of them, Claude joins that channel.